Scope creep in agentic coding can be prevented by writing tests for each new requirement before implementing it, according to Anthropic's guide to scaling agentic coding. A developer might send "write tests for user registration" and then "implement the registration logic to pass these tests" instead of asking for the whole feature in one request. Each step ends with a test run and a review of the changes. Claude Code, Anthropic's agentic coding tool, can assist in analyzing those results, though the guide says to hold off on wider scope until what exists works.